A worker that should reach an API endpoint other than the default can be redirected in self-hosted Claude Managed Agents (beta) with an optional variable on its host, `ANTHROPIC_BASE_URL`. A host that handles webhooks has a separate concern, which is checking the payloads that arrive. The key for that check goes on the webhook handler host as `ANTHROPIC_WEBHOOK_SIGNING_KEY`. You set both variables yourself.